**`AADSTS650057` and `AADSTS65001`**

`AADSTS650057` during Entra ID sign-in for Claude Desktop on 3P with Microsoft Foundry means that the app registration lacks the `user_impersonation` permission. Add it under **API permissions**. `AADSTS65001` means that neither an administrator nor the user has consented to `user_impersonation`. Select **Grant admin consent** on the **API permissions** page, or have the user accept the consent prompt if the tenant allows user consent.